**From outcome to candidate threat: a lookup guide for agent systems**

Anthropic's guide "Zero Trust for AI Agents" describes attacks on AI agents together with the outcomes that they produce. Reading those descriptions backward, from outcome to attack, gives the pairings below. An outcome matches a threat's description without proving that the threat is the cause.

**If there is a billing spike or a denial-of-service condition,** consider resource exhaustion. These attacks exploit the automated nature of agent operations, and loop amplification causes agents to call costly APIs repeatedly.

**If a high-privilege agent acted on instructions relayed by a low-privilege agent,** consider the confused deputy problem. A compromised low-privilege agent passes along valid-looking instructions, and the high-privilege agent executes them without verifying what the original user intended. Multi-agent systems have dynamic and often implicit trust relationships, and routine coordination and delegation among agents amplify the problem.

**If an agent keeps serving an attacker's goals session after session,** consider memory poisoning. Agents that persist context across sessions can have that memory corrupted, so that later reasoning is biased, unsafe or actively aiding data exfiltration. Malicious instructions implanted in assistant memory can compromise current and all future sessions, long after the initial injection.

**If a new user's session in a multi-tenant environment shows misinformation, unsafe code execution or incorrect tool actions,** consider shared context poisoning. The attack exploits reused or shared contexts. Attackers inject data through normal interactions, and a new session may inherit the poisoned context.